Finding where input an attacker could control enters the code, scanning for suspicious links and verifying the findings were steps in the Anthropic security team's internal review workflow. Anthropic turned that workflow into a generally available command. Jason Clinton, the company's Deputy CISO, wrote on July 21, 2026 that his team's first approach was a CLAUDE.md instruction telling the agent to run it last, just before opening a pull request. The command is:

```
/security-review
```